**Q: We shipped a new version of our component library last week, but Claude Design still shows the old components. Doesn't the design system track our code live?**

It doesn't. A design system synced from your code keeps a copy of your components from the last sync. If the library has changed since then, the copy in Claude still holds the earlier versions, and that explains what you're seeing.

Sync the design system again so that Claude Design has the updated library to work from. Make that a habit after each release: whenever the component library changes, refresh the synced design system before you prototype with it, so the components on your artboards are the current ones.